Turning a described vibe into a personalized playlist is possible in a Claude conversation. The listener says what vibe they want, and a playlist is made to match that description. The condition is the type of account, since the feature is listed for Spotify Premium listeners. It belongs to the Spotify plugin in the Claude marketplace on claude.com.